The `shares` path of a plugin, `GET /v1/organizations/plugins/{plugin_id}/shares`, returns the recipients that the owner of a member-owned plugin has chosen. Results come newest first, sorted by `granted_at` descending. A recipient is one of three types: `organization` for every member, `rbac_group` for a group, or `organization_member` for a named member. The `target_type` filter narrows the list. This Claude Enterprise Plugins API endpoint requires the `read:plugins` scope.